Extended thinking on Claude Platform is a legacy setting in which a request sets `thinking.type` to `"enabled"` and supplies a token budget in `budget_tokens`. Only select Claude models support it, and the Messages API is the only place a developer can set that budget. Each supported model carries one of two statuses, available or deprecated. The list of supported models also differs between the Claude API, Amazon Bedrock, Claude Platform on AWS, Google Cloud and Microsoft Foundry.

```python
thinking={"type": "enabled", "budget_tokens": 10000}
```